**Q: Which TypeScript SDK version has async tools? And do Managed Agents get them?**

Async tools arrived in version 1.19.0 of the Anthropic TypeScript SDK, dated 2026-12-09. The release added three pieces for them: a `status` field on tool results, the `wait_20261101` tool, and `capabilities.async_tools`.

Claude Managed Agents was covered in the same release. It gained `async_tools` on both sessions and deployments, and it gained `permission_policy` on custom tools. If your types lack `async_tools` on a Managed Agents session or `permission_policy` on a custom tool, check whether your installed SDK predates 1.19.0.